**We raised the budget on our session. Will all the paused workflow runs pick up again, including one that paused when I interrupted?**

Count on it only for the runs the budget paused. In Claude Managed Agents (beta), raising or removing a session's budget resumes those dynamic workflow runs. Each gets a `workflow_run.status_running`, even a run that had no thread at work, and the session reports `running` again unless a call is waiting on your client.

A run that your interrupt paused is different: the budget change might not resume it. For that run, send a `user.message` asking the agent to resume. If the session is `idle` with `budget_reached`, raise or remove the budget first, since the message returns 400 until then.